# Reading a command file: `process-letter.md`

Anthropic's anthropics/financial-services repository on GitHub defines the `/process-letter` command of its Investment Banking plugin in `plugins/vertical-plugins/investment-banking/commands/process-letter.md`. The whole file is short enough to read in full:

```markdown
---
description: Draft a process letter or bid instructions
argument-hint: "[IOI or final bid]"
---

Load the `process-letter` skill and draft process correspondence.

If a letter type is specified (IOI, final bid, management meeting invite), use it. Otherwise ask the user what stage the process is in.
```

Two fields sit in the header between the dashed lines. The `description` states what the command produces, which is a draft of a process letter or of bid instructions. The `argument-hint` suggests what a user might type after the command name: either IOI (indication of interest) or final bid. The command table in the plugin's README shows a different placeholder, listing the command as `/process-letter [deal]`.

The body holds the instructions for Claude. Its first sentence hands the work to a skill that shares the command's name, `process-letter`, and sets the task as drafting process correspondence. The file contains no letter template of its own.

What follows is a single branch that depends on the user's input. When the user has named a kind of letter, Claude is told to use that kind. The body lists three, adding a management meeting invite to the two in the hint. When the user has named none, the file sets no default type, and Claude is directed to ask which stage the process has reached.